One reason a requested review never appears on a pull request is that Code Review in Claude Code isn't on for that repository. An Owner or a Claude Ship admin is the person who can add it. A review may still be possible before then when a Claude Approvals policy reads Claude's review. In that situation, a new comment holding this command and nothing else can start one:

```
@claude review
```